**`vaults.credentials.create()` is called once per declared MCP server**

`vaults.credentials.create()` adds a credential to a vault, the store that Claude Managed Agents uses for session secrets. Call it for each MCP server in the agent's config: three declared servers mean three credentials. The vault can be one that already exists, or a new one from `vaults.create()`. Credentials placed in a vault are write-only, so their values go in but cannot be read back out.